**`handleRejoinVideoOpenURL:item:videoDelegate:complete:`**

`handleRejoinVideoOpenURL:item:videoDelegate:complete:` is the key video method of the Zoom Contact Center iOS SDK, as listed in the iOS reference map of the Zoom plugin. The plugin is a partner-built Claude plugin for planning, building and debugging Zoom integrations, stored in Anthropic's knowledge-work-plugins repository. The method's name has four parts, each ending in a colon: `handleRejoinVideoOpenURL:`, `item:`, `videoDelegate:` and `complete:`.

```
handleRejoinVideoOpenURL:item:videoDelegate:complete:
```